Re-enabling idle cleanup after a rollback of self-hosted Claude Managed Agents follows a fixed sequence. Idle cleanup deletes the `/workspace` files of sessions that stay idle past a limit.

1. Confirm that the running release is newer than 0.17.x and that your usual idle limit has passed since any backup restore.
2. Copy the session files that you want to keep.
3. Put back the limit that you wrote down during the rollback.

Copying precedes the last step because sessions past the limit can lose files within minutes.